For work in Google Analytics 4 (GA4) and Google Search Console, the Claude plugin marketplace lists a set of 20 practical skills packaged as one plugin. Both Google products are covered by the same package, whose listing describes setup, reporting and diagnostic tasks. The plugin comes from Automations.app, and its name is Analytics & Search Console Skills.